An appliance maker translates a dishwasher manual into fifteen languages by launching fifteen requests together. All begin with the same manual, marked for caching, yet the bill shows every one charged at full price.

Timing explains it. On the Claude API, a prompt cache entry becomes readable only after the first response begins streaming. N parallel requests with an identical prefix (the shared opening of the prompt) are all still writing at the same moment, so none can read from the others.

The fan-out needs a short stagger:

1. Send one request.
2. Await its first streamed token, with no need to wait for the whole translation.
3. Fire the remaining N-1, here fourteen.

Those fourteen read the cache that the first request just wrote. The `cache_control` marker should sit at the end of the shared manual, ahead of the instruction naming the target language.